The Compliance API's Claude Tag transcript support, a beta for Claude Enterprise organizations announced on November 3, 2026, brings work given to Claude in Slack within reach of an organization's compliance review. In Anthropic's words, "What people hand to Claude in Slack can be part of the same compliance review as their chats and Cowork sessions." The changelog entry tags the feature for two departments, Security and Legal.